Tools added or withdrawn mid-conversation can persist through a summary without being restated, provided the compaction request was sent with the `inline-tools-2026-09-15` beta header. Two further conditions hold afterward: the summary block goes back exactly as received, and each request that includes it sends the same header. Whether re-declaration is needed can be read from the block itself. In Claude API on-demand compaction (beta `compact-2026-09-04`), a `compaction` block with a `tool_changes` field holds the net changes, while one without the field holds none and requires re-declaring them.